**I audited the eval for our Claude API project and honestly found nothing wrong. It feels lazy to hand in an empty report. Should I dig up a few nitpicks so it looks thorough?**

Don't. An eval audit that finds nothing wrong is a valid result, and the right report says that things are fine. The audit's job is to establish whether the eval is sound enough to tell you which model, prompt or configuration is better. If you looked at the actual code, config and data, and the task design, harness, metrics, grader and ability to detect the change all held up, then "this is sound" answers the question your team asked. Concerns should never be manufactured to fill space in the report.